**A comment in our config says "Fable 5 disabled, access pulled." It has no date on it. Is it stale?**

It is out of date as of July 1, 2026. On that day Anthropic restored access to Claude Fable 5 (`claude-fable-5`) and to Claude Mythos 5 (`claude-mythos-5`), and published a statement with more information at https://www.anthropic.com/news/redeploying-fable-5. Keep in mind that the two models had different audiences when they launched on June 9, 2026: Claude Fable 5 was open to all customers, while Claude Mythos 5 was for Project Glasswing participants.